To stop Claude Code from prompting for each MCP server in a project's `.mcp.json` files, approve them all at once. You can choose to approve all servers in the approval dialog, and Claude Code saves that decision in `.claude/settings.local.json`. The Boolean key it writes there, which you can also set yourself, is `enableAllProjectMcpServers`. Servers rejected by a `disabledMcpjsonServers` entry are not covered by this blanket approval.

```json
{
  "enableAllProjectMcpServers": true
}
```